**Doesn't a message thread save every response automatically? The fallback model's output seems to be missing from mine.**

That is expected. When a Claude API request uses server-side fallback together with Resumable Messages (beta, header `resumption-2026-10-08`), a message thread doesn't store a response that came from the fallback model. Keep your own copy of the conversation for this case. If the fallback model's response pauses, resume it by sending that response's token along with the full conversation, because the thread doesn't hold that output. As with any resume under server-side fallback, keep `model` and `fallbacks` the same; the fallback model that paused continues the turn. The resuming request won't fall back again if Claude refuses it.